**Q: Is there a way to un-archive an MCP tunnel in Claude Enterprise once the compromise is cleaned up? Our users want their tools back.**

No. Archiving is permanent, so you restore service with a new tunnel, and the Owner and the engineer who runs the stack do that work together. If a cluster or host could be compromised, rebuild or replace it before anything else. Next, settle whether you reuse your configuration files or start with new ones, and follow the Helm setup or the Docker Compose setup. The new tunnel needs new tokens and a new certificate authority (CA). Finish by adding the connectors again, which have new URLs.